Guests at a ski resort ask a chatbot about lift status, and the bot, on Claude Opus 4.1, should always check the live feed. Its developer has held off making the check mandatory, expecting a large jump in tokens.

In Claude tool use, `tool_choice` is the setting that requires a call, and it changes the size of the special system prompt that the API automatically includes with `tools`. On Claude Opus 4.1, Claude Opus 4, and Claude Sonnet 4, that prompt adds 313 tokens for `auto` or `none` and 315 tokens for `any` or `tool`. The gap is two tokens. The `tool_use` and `tool_result` blocks from each check count separately.

Availability is limited. All three models are retired except on Claude Models on Google Cloud (Google managed), and Claude Opus 4.1 also remains on Bedrock.